**One pre-deployment step shared by Helm and Docker Compose tunnels**

Suppose a team runs one Claude Enterprise MCP tunnel through Helm and plans a second through Docker Compose. Each method has its own setup path, yet the check to perform ahead of deploying is identical for both, so the team has only one procedure to learn. That check is verifying the release, and it should be completed before the tunnel stack is deployed by either method.